A code-review bot starts a thread on Claude Fable 5.1, sends one turn to Claude Opus 5.5, then returns to Claude Fable 5.1. Its maintainer wonders whether the detour wipes the first model's analysis.

Preserved thinking, the Claude API feature that determines which returned thinking blocks a model can use, handles the round trip this way when one history is sent throughout:

- **On Claude Fable 5.1:** thinking 1 is read, and thinking 2 is new.
- **On Claude Opus 5.5:** thinking 1 and 2 are not read, because this model can't read Claude Fable 5.1's blocks. No error occurs, and thinking 3 is new.
- **Back on Claude Fable 5.1:** thinking 1, 2 and 3 are all read, and thinking 4 is new.

So Claude Fable 5.1 regains its own blocks and also reads the one Claude Opus 5.5 produced. The bot only has to change the model ID and resend everything.